**When a proxy refuses Claude Code's extra beta header**

Requests from Claude Code to Bedrock, Google Cloud and the Claude apps gateway have carried one additional beta header since version 2.1.347, and a proxy might refuse it. One answer is to allow the header through the proxy. The other removes every beta header, not just the new one, by setting this variable:

```
CLAUDE_CODE_DISABLE_EXPERIMENTAL_BETAS=1
```